An integration that still sends `mcp-client-2026-09-15` or `mcp-client-2025-11-20` never gets pictures from Model Context Protocol (MCP) tools through Claude's beta MCP connector: a stand-in `text` block arrives where the image would be. The outcome is harsher if the conversation history already includes an image inside an `mcp_tool_result` block, because the Messages API then rejects the request with a 400 error. Both cases trace back to the missing header, `mcp-client-2026-11-21`.